**Laying out user content and defined categories in tagged prompt blocks (Python)**

A moderation prompt for the Claude API can hold the user's text in `<message>` tags and the policy in `<categories>` tags, with each policy entry written as `{category}: {definition}` and the entries joined by newlines:

```python
unsafe_category_str = "\n".join(
    f"{category}: {definition}"
    for category, definition in unsafe_category_definitions.items()
)

prompt_excerpt = f"""Message:
<message>{message}</message>

Unsafe Categories and Their Definitions:
<categories>
{unsafe_category_str}
</categories>"""
```

Producing those entries takes a name-to-definition mapping rather than the plain `unsafe_categories` collection used by `moderate_message`. Anthropic's example function that makes this change is `moderate_message_with_definitions(message, unsafe_category_definitions)`.